`slack_channel_id`, when added to the Claude Tag API's channel list request, turns the request into a lookup of one channel. As a query parameter it holds Slack's own channel ID. The request then doesn't page: the cursor and any valid limit are ignored, and the response contains no cursor. Java names the parameter `slackChannelId`, PHP `slackChannelID`, and C# and Go `SlackChannelID`. The API is in beta for Claude Enterprise organizations only.